**Briefing for security leads: how fast would you notice?**

*Subject:* detection guidance in Anthropic's "Zero Trust for AI Agents" guide, Phase 8 of the agent implementation workflow, titled "Measure what matters."

*The concern.* An agent treated as a black box gives its operators no way to tell intended results from work done for an attacker after a compromise. The guide's definition of visibility therefore goes beyond observing actions. It includes understanding why an agent acted and receiving that information in time to respond. According to the guide, these factors determine whether a team catches divergent behavior early or faces catastrophic failure.

*What to instrument first.* Two metrics precede all others. Dwell time is the span between an anomaly occurring and a human becoming aware of it. Coverage is the fraction of alerts that get investigated. The guide gives two reasons for the priority: no other metrics offer AI automation as much leverage, and these two matter most as exploit windows shorten.

*The target.* Detection speed describes how quickly a team becomes aware that an agent is behaving unexpectedly, and the clock runs from anomaly occurrence to human awareness. For critical systems, the guide's target is detection within an hour. It notes that the difference between minutes and days translates directly to damage contained.

*Two questions to put to the team.* The guide says security teams should be able to answer both:

- "would we know within an hour if an agent went rogue?"
- "Can the team take time off without worrying about undetected agent misbehavior?"

*If the answers are uncertain,* the guide's conclusion is that the foundational controls need more work.